**My manager wants to check the same report every week, and I'd rather not paste results into messages each time. Can the Deepline plugin give her a stable link?**

That is the job of the build-view skill in the Deepline plugin for Claude. It shares results or keeps a recurring report through what Deepline calls a view: a fixed URL on views.deepline.com that shows what a Play returns. Every run is kept as a version, so earlier runs remain available alongside the latest one. The listing says to use build-view when results go to other people, which fits a report your manager reads on a regular basis.